A Python developer at a logistics firm needs her nightly job to get a Zoom access token, and she would like to copy from code that Zoom itself maintains. Her colleague, meanwhile, is building an app that individual users sign in to.

The `build-zoom-rest-api-app` skill in the Zoom plugin for Claude, from anthropics/knowledge-work-plugins, lists five official OAuth sample repositories by Zoom, all under github.com/zoom. `oauth-sample-app` is the OAuth sample. `server-to-server-oauth-starter-api` is the S2S OAuth starter, where S2S means Server-to-Server. `user-level-oauth-starter` covers User OAuth. `server-to-server-oauth-token` is the S2S token sample, and `server-to-server-python-sample` is the Python S2S sample.

The skill pairs Server-to-Server OAuth with backend automation, so she would start at https://github.com/zoom/server-to-server-python-sample. Her colleague would look at https://github.com/zoom/user-level-oauth-starter.